The `/feature-dev` command of the Feature Development Plugin (anthropics/claude-plugins-official) covers the case where a user defers on the clarifying questions asked in Phase 3. Its instruction is: "If the user says "whatever you think is best", provide your recommendation and get explicit confirmation." Claude is therefore told to state what it recommends and to have the user confirm that recommendation explicitly.